Parents send a summer camp's signup service two kinds of PDF forms: some accept typed entries and some are flat pages. The developer's first draft put both procedures in Claude's main PDF instructions, ahead of far more common tasks.

Anthropic's PDF example for Agent Skills keeps the form-filling workflow in a bundled file, `pdf/forms.md`, and not in `SKILL.md`, which only tells Claude to read `./forms.md` when a form needs filling. The workflow begins by checking whether the PDF has fillable form fields, with a script run from that file's directory:

```bash
python scripts/check_fillable_fields <file.pdf>
```

Depending on the result, Claude follows either the "Fillable fields" or the "Non-fillable fields" instructions. The fillable branch then runs this script, from the same directory:

```bash
python scripts/extract_form_field_info.py <input.pdf> <fields.json>
```

The camp's developer moves both procedures into a similar file.